The `aura-theme` skill is part of Vaadin Skills, a Claude marketplace plugin for Vaadin 25 applications. It generates and customizes CSS configurations for the Vaadin Aura theme. The skill is meant to be used when someone wants to create a new theme, adjust visual styles, customize a design system, pick colors or change typography.